An online used-book store wants Claude to return a list of books from a scanned inventory sheet's text. The Java developer has a local variable of type `List<Book>` and tries to get a schema from it, but no valid schema results.

Generic type erasure is the obstacle. Java keeps generic type information for fields in a class's metadata and erases it in other scopes. The Claude Java SDK, which derives the JSON schema for structured outputs (schema-conforming JSON replies) from Java classes, can read `List<Book>` from a field but can't derive a valid schema from a local variable of the same type.

The remedy is a wrapper class that holds the list as a field, where `Book` is the store's own class:

```java
static class BookList {
    public List<Book> books;
}
```

He then passes `BookList.class` to `outputConfig(Class<T>)`, and the schema is derived from `BookList.books`.